On Claude Platform, server-side fallback is unavailable for Message Batches, the batch processing feature that runs many Messages API requests asynchronously. A request that a safety classifier declines inside a batch stays declined, and the platform does not pass it to a second model on its own. The developer's code has to gather those refused requests from the batch results and send them to another model itself.